HTTP status `400`, with the error type `invalid_request_error`, is how the Claude API rejects a request that names an unusable beta in its `anthropic-beta` header. That header turns on experimental features before they join the standard API. A name is unusable when it is invalid or when the caller's organization lacks access to that beta. The raw request below carries an invalid name and gets the `400` response:

```http
POST /v1/messages
Authorization: Bearer YOUR_API_KEY
anthropic-version: 2026-10-21
anthropic-beta: invalid-beta-name
content-type: application/json
```